**Troubleshooting long autonomous Claude tasks**

These entries apply to Claude agents whose work spans several context windows, meaning the task continues after one window's token space is used up.

*Every new window spends time working out how to launch the project.* Encourage Claude to create a setup script, for example `init.sh`, which gracefully starts servers and runs test suites and linters. A script like this prevents repeated work after a fresh start.

*Claude leaves context unused or moves on with components unfinished.* Prompt it to complete components efficiently before it turns to the next one, and encourage full use of the context:

```text
This is a very long task, so it may be beneficial to plan out your work clearly. It's
encouraged to spend your entire output context working on the task - just make sure you
don't run out of context with significant uncommitted work. Continue working
systematically until you have completed this task.
```

*UI changes go unchecked because nobody is watching each step.* The longer an autonomous task runs, the more Claude needs a way to verify correctness without continuous human feedback. For interface work, provide the computer use tool, the browser use tool, or a browser automation MCP server.

*After a reset, Claude starts on new features without getting oriented.* Spell out how a fresh window begins. Tell it to "Call pwd; you can only read and write files in this directory." Follow with "Review progress.txt, tests.json, and the git logs," where those two files hold progress notes and test statuses. Finish with "Manually run through a fundamental integration test before moving on to implementing new features."